**Q: Which parameter enables the text watermark on Claude Mythos 5.1? Can't find the flag.**

You won't need one. Since their launch on September 1, 2026, text generated by Claude Mythos 5.1 (`claude-mythos-5-1`) and Claude Fable 5.1 (`claude-fable-5-1`) has carried Anthropic's text watermark without any action from the developer.

Marking requires no changes on either side of the call. Your requests stay as they are, with nothing to add for the watermark, and the code that handles responses stays as it is too. An integration that moves to one of these two models gets watermarked text simply by using the model.